Claude Platform on AWS is operated by Anthropic, which processes and stores customer content, such as prompts and outputs, on AWS infrastructure. One exception depends on when the workspace was created. For workspaces created before September 18, 2026, 00:00 UTC, Anthropic might process and store that content outside AWS. Anthropic's data use policies describe how content and metadata are processed and stored.